To trim costs on a chess-coaching app, a developer proposes letting requests move around within a geographic area instead of staying in one region. The app uses Claude Sonnet 4.6 on Claude Models on Google Cloud (Google managed), and she assumes that looser routing is cheaper.

What she describes is a multi-region endpoint, which routes dynamically within a geographic area. Google's managed platform offers it alongside global endpoints starting with Claude Sonnet 4.5, Claude Haiku 4.5, and Claude Opus 4.5. Her current regional endpoint is a type offered for Claude Sonnet 4.6 and earlier models. Switching between those two wouldn't remove the surcharge, since regional and multi-region endpoints both include a 10 percent premium over global endpoints. The global endpoint is the option without it.